A ledger entry built from one line of a vendor statement cannot be audited afterward, because that line lacks a tax breakdown, line items and invoice detail. A statement is therefore useful for spotting gaps between the vendor's records and the books, and is not a basis for new entries. This is the reasoning behind a firm rule for Claude in ap-processor, a skill in Anthropic's small-business plugin: "Never create a bill from a statement line."